**Worked example: three design decisions for an inventory integration**

A team plans to sync stock levels from a supplier's API. It follows the advice in Anthropic's article "How to integrate APIs seamlessly" (October 27, 2025) and settles three questions before deployment.

*Decision 1: how much traffic the API allows.* The team reads the supplier's documentation for the rate limit threshold, the reset window after which the allowance renews, and the counting method. Vendors differ on the last point, since some count per user, some per IP and some per API key. The article says this upfront analysis prevents the trial-and-error cycle in which a team discovers rate limits only through production failures.

*Decision 2: how updates arrive.* The options are webhooks, where the supplier notifies the team of each change, and polling, where the team's client checks the API on a schedule. The article ties the choice to latency requirements, data volume and infrastructure constraints. The team therefore writes down how quickly a stock change must appear, how much data will move and what its infrastructure can support.

*Decision 3: what happens when the API changes.* The team adopts the article's three recommendations. It builds a versioned client that supports multiple API versions at the same time. It adds schema validation, a check of data against the expected structure, to catch breaking changes early. It also plans an adapter layer to translate between the old and new response formats.